**Who kicked off an agent-owned remote session?**

When an automated agent owns a remote session (a Cowork session in an Anthropic-managed cloud environment), the session's `user` is null, yet a person may still have set it in motion, perhaps with a mention of Claude in Slack or through a scheduled trigger. The Compliance API's List remote sessions endpoint reports that person's `id` and `email_address` in `started_by_user`. Expect null there if no human initiated the agent's session. Sessions that a user owns also show null, because the owner in `user` is already the starter.